**How to give a team your organization's plugin in Slack (Python SDK)**

This procedure adds a plugin that your organization published to a Claude Tag Bundle, the object that gives Claude tools in the Slack channels and workspaces it's attached to. It uses the Claude Tag API, which is in beta and limited to Claude Enterprise organizations.

1. Set `ANTHROPIC_API_KEY` to an Enterprise Admin API key. You need `read:plugins` to find the plugin's ID, `read:claude_tag` to see the Bundle's current plugins, and `write:claude_tag` to save the change. Have the Bundle's `capp_` ID ready too.
2. List plugins with the Plugins API using the filter `owner_type=organization`. Copy the `id` of the plugin you want, which starts with `plugin_`.
3. Read the Bundle's list, append the new ID, and send the complete list back.

```python
import anthropic

client = anthropic.Anthropic()
bundle_id = "capp_011CZkZjLP1cWxj5EtMmdgbq"

current = client.beta.organization.claude_tag.bundles.plugins.retrieve(bundle_id)

result = client.beta.organization.claude_tag.bundles.plugins.update(
    bundle_id,
    plugin_ids=[*current.plugin_ids, "plugin_01Mr2wP7sU3aJ8vX5cY6nS9t"],
)

for plugin_id in result.plugin_ids:
    print(plugin_id)
```

The loop prints the Bundle's new list, because the update response holds it. If the plugin doesn't meet the conditions for adding plugins, the API refuses to add it.

Review the plugin and pick your timing before step 3. Once added, its hooks and MCP servers run in the sessions that use the Bundle. The update itself can also end a session that is running in a channel using the Bundle and start a new session in its place, which interrupts whatever work was underway.